# Worked Example: A Student's Five-Minute Self-Reflection

Maya, a fictional biology student, is taking the AI Fluency for Students course on Claude Academy. One exercise asks her to clarify her position as a learner before engaging with AI. It is estimated at 5 minutes and has three parts: academic context, learning style and challenges, and AI experience and goals. Her notes for the first two parts follow.

**Academic context**

| Prompt | Maya's note |
|---|---|
| Subject and level (major, year, specific courses) | Biology major, second year, taking genetics and statistics |
| Strongest and weakest subject areas | Strong in cell biology, weak in statistics |
| Typical assignment types | Lab reports and problem sets |
| Goals this term and beyond | Pass statistics with real understanding, then join a research lab |

**Learning style and challenges**

| Prompt | Maya's note |
|---|---|
| How she learns best (visual, verbal, hands-on and so on) | Hands-on |
| Most challenging aspects of learning | Abstract formulas |
| Where she most needs help | Choosing the right statistical test |
| What motivates her to learn and persist through difficulties | Seeing a method work on real data |

She then completes the third part in the same way.

Reading her notes, Maya sees two ways to use AI on problem sets. It could solve them for her, which the course's AI Fluency Framework calls automation. It could also work with her and add to her own effort, which the framework calls augmentation and considers more valuable in a learning context. Because her goal is to understand statistics, she picks augmentation.